**We have to stay on AWS, and I can't find Claude Fable 5.2 among Bedrock's models for keeping thinking through compaction. Am I stuck on 5.1?**

Not if you use the other AWS route. Claude Platform on AWS lists Claude Fable 5.2 for compaction and preserved thinking, the beta feature that lets thinking in turns kept after an API-written summary stay valid. Amazon Bedrock doesn't list it.

The same split applies to Claude Opus 5.6 and Claude Sonnet 5.6: of the two AWS options, only Claude Platform on AWS has them. For any of those three models, choose Claude Platform on AWS and call the Messages API with the `compact-2026-09-04` beta header. Claude Mythos 5.2 and Claude Mythos 5.1 aren't listed on either AWS route.